**My research agent only searches the web and calls an MCP server. Must I deploy workers for it?**
*This is on self-hosted Claude Managed Agents. I figured every tool call runs through a worker.*

Not those two kinds. On a self-hosted Claude Managed Agents server, MCP tools and web tools don't need a worker. They do need configuration, though: both are off after you install the server, and each requires a server setting before it works. Set them up before you create the agent. Web tools also depend on your inference provider. If the agent ever makes a call that does need a worker and none is polling its environment, the session stalls without an error.